Update Bundle Credential changes an existing credential of a Claude Tag Bundle through Anthropic's beta organization API:

```
POST /v1/organizations/claude_tag/bundles/{bundle_id}/credentials/{credential_id}
```

The credential keeps its identifier after the change. Any field that the request leaves out remains unchanged. If any one field is refused, none of the fields is stored.